Simple, high-volume requests such as sorting support tickets by intent are work that Claude Haiku 5.5 (`claude-haiku-5-5`) handles at low effort. To request that level in a Messages API call with the Anthropic Python SDK, the ticket routing example nests the effort value inside a dictionary and passes it as an argument to `client.messages.create`, next to `model`, `max_tokens` and `messages`. The parameter that receives the dictionary is `output_config`:

```python
output_config={"effort": "low"}
```